Gabriel's platform team ships developer tools through npm, and he would like the shortest possible firewall list for Claude Code. His plan is to drop `downloads.claude.ai` completely, since nobody runs the native installer.

Part of that plan holds. When Claude Code is installed through npm, or through a binary distribution that the organization manages itself, end users don't need the native installer and auto-updater uses of `downloads.claude.ai`. The other uses of hosts on Claude Code's network allowlist apply whatever the install method, and `downloads.claude.ai` also serves plugin executable downloads. Removing the host entirely would block those.

Gabriel also has to keep the package registry in mind: npm and bun installs of Claude Code need `registry.npmjs.org`, unless his organization mirrors that registry.